**Troubleshooting: the Deepgram transcription cell in the Claude Cookbook notebook**

*Applies to:* the Python notebook in the Claude Cookbook, published April 10, 2024, that transcribes prerecorded audio with Deepgram and then has Claude draft interview questions. The entries below concern the cell that sends audio to Deepgram.

**The cell prints "Failed to download audio file".** This message comes from the download step, before any audio reaches Deepgram. The notebook fetches the recording itself and proceeds only on HTTP status 200:

```python
response = requests.get(AUDIO_FILE_URL, timeout=60)
if response.status_code == 200:
    buffer_data = response.content
else:
    print("Failed to download audio file")
    return
```

With any other status, the function returns and never builds the payload `{"buffer": buffer_data}` that Deepgram would receive. Check that `AUDIO_FILE_URL` points to a hosted audio file.

**The cell errors although you already use Deepgram.** Two fixes are the most common. First, your installed `deepgram-sdk` may need updating. Rerunning the dependency cell takes care of this, since one of its lines carries the `--upgrade` flag:

```python
%pip install requests ffmpeg-python
%pip install deepgram-sdk --upgrade
%pip install requests
%pip install anthropic
```

Second, your Deepgram account may be short of credits, so check the remaining balance.

**The cell succeeds but `transcript.json` is not visible.** The notebook stores Deepgram's reply in `transcript.json` by writing out `response.to_json(indent=4)`. A short gap between the end of the cell and the file's arrival in the content directory is expected behavior. Wait a few moments and look again.